Launch of a pet-boarding kennel's reservation agent is on hold because a reviewer found a warning in the connector's log about the size of a UDP buffer and filed it as a blocker.

The ticket can be downgraded. In a stack for MCP tunnels on Claude Platform (research preview), cloudflared, the component that connects outbound to the tunnel edge, might log warnings about UDP receive buffer sizes. They are a QUIC tuning hint, not an error.

If the tunnel really won't connect, the cloudflared logs are still the first place to look, but for other causes. The common ones are a `TUNNEL_TOKEN` that is missing, expired, or copied incorrectly, and a firewall blocking outbound TCP/UDP on port 7844 to the tunnel edge.